**Page size for compliance group members**

*Question:* Max results per call when listing compliance group members in the Claude API?

*Answer:* 1000. The List Compliance Group Members endpoint (`GET /v1/compliance/groups/{group_id}/members`) has an optional query parameter named `limit`, a number that sets the maximum count of results. Its allowed range runs from a minimum of 1 to a maximum of 1000. When you omit it, the default is 500. To ask for the largest page:

```bash
curl "https://api.anthropic.com/v1/compliance/groups/$GROUP_ID/members?limit=1000" \
    -H 'anthropic-version: 2026-10-21' \
    -H "Authorization: Bearer $ANTHROPIC_COMPLIANCE_API_KEY"
```

A group with more members than the limit needs further requests. Pass the response's `next_page` token as the `page` query parameter to get the next set.